Fetching expenses in one step and checking budgets in another is the kind of structured, sequential code that can raise an agent's number of Claude API calls. A Claude Cookbook tutorial from November 24, 2025, run with `claude-sonnet-4-6` on a mock expense API, gave this as the reason a reader might see more calls than with traditional tool calling, although its comparison table showed 4 on both sides. The approach that produced such code was Programmatic Tool Calling (PTC), where tool invocations come from Claude's code in the code execution environment.